**`client.Beta.Organization.Apps.ProjectTagKeys` (Anthropic Go SDK, beta)**

`client.Beta.Organization.Apps.ProjectTagKeys` is a beta service in the Anthropic Go SDK with only two methods of its own, and both are reads. `Get` fetches one project tag key through GET /v1/organizations/apps/project_tag_keys/{project_tag_key_id} and returns `*anthropic.BetaProjectTagKey`. `List` calls GET /v1/organizations/apps/project_tag_keys and returns `*pagination.PageCursor[anthropic.BetaProjectTagKey]`. Both take a context first, and only `Get` takes an ID.

```go
client.Beta.Organization.Apps.ProjectTagKeys.Get(ctx context.Context, projectTagKeyID string, query anthropic.BetaOrganizationAppProjectTagKeyGetParams) (*anthropic.BetaProjectTagKey, error)
client.Beta.Organization.Apps.ProjectTagKeys.List(ctx context.Context, params anthropic.BetaOrganizationAppProjectTagKeyListParams) (*pagination.PageCursor[anthropic.BetaProjectTagKey], error)
```